**Q: Our developers work on remote machines over SSH. What can an admin configure for that in Claude Desktop on 3P?**

Claude Desktop on 3P (third-party) has seven Capabilities keys for SSH. Six of them also work with the Admin Console:

- `sshHostAllowlist`: SSH host allowlist
- `sshConfigs`: SSH connections
- `sshClientPath`: SSH client program
- `sshTransport`: SSH connection engine
- `sshHostSandboxUnavailable`: When the sandbox cannot start on an SSH host
- `remoteFileDownloads`: SSH and WSL file downloads

The seventh, `sshHostProgramsPreinstalled` ("Use preinstalled programs on SSH hosts"), is the exception and has no Admin Console badge. Managed-configuration keys can be set in an MDM profile or the local configuration file, or returned from a bootstrap server, unless a label on the key's entry says otherwise.